**What separates an "agentic" coding tool from the AI coding assistants I've used for years?**

The FAQ in Anthropic's article on agentic coding puts the difference in terms of scope and who finishes the job. Traditional AI coding tools suggest individual functions or code snippets based on immediate context. Integration, testing and making sure the code follows project conventions remain your responsibility. Agentic coding tools, by Anthropic's description, understand your entire project, plan implementation approaches and execute complete workflows autonomously. What they deliver is a tested, integrated feature that follows your established patterns, rather than a fragment for you to fit in.